**Which error types does `BetaManagedAgentsErrorObject` cover? I want my switch statement to be complete.**

`BetaManagedAgentsErrorObject`, in the beta Memories API for Claude Managed Agents, is a union of 12 types. Nine are invalid request, authentication, billing, permission, not found, rate limit, gateway timeout, API and overloaded errors:

```
BetaInvalidRequestErrorObject
BetaAuthenticationErrorObject
BetaBillingErrorObject
BetaPermissionErrorObject
BetaNotFoundErrorObject
BetaRateLimitErrorObject
BetaGatewayTimeoutErrorObject
BetaAPIErrorObject
BetaOverloadedErrorObject
```

The remaining three are `BetaManagedAgentsMemoryPreconditionFailedErrorObject` (type `"memory_precondition_failed_error"`), `BetaManagedAgentsMemoryPathConflictErrorObject` (type `"memory_path_conflict_error"`) and `BetaManagedAgentsConflictErrorObject`. That last one has type `"conflict_error"` and an optional `message` string.